To see how many tools a connected server offers in Claude Code, or to spot a server that claims to support tools yet provides none, open the `/mcp` panel. Servers here means Model Context Protocol (MCP) servers. Every connected one appears with its tool count beside it, and any server that declares the tools capability while exposing zero tools gets flagged in the panel.